**Old advice in history, no advisor on this turn**

A Claude API conversation may contain results from earlier advisor-model consultations while the current request offers no advisor at all. The leftover `advisor_tool_result` blocks are accepted, and the model simply has no advisor to call on that turn. What keeps them accepted is the beta header, so continue sending it after the advisor tool is dropped from `tools`:

```
anthropic-beta: advisor-tool-2026-03-01
```

The header covers only those blocks. A pending advisor call, or thinking blocks invalidated by the removal, can still produce a 400.